Two or three candidates are shown for each unfilled buying-committee role, each with a title and a reason they fit. They are drawn from Common Room's Prospector contacts at the account's domain, narrowed by title and seniority. The gaps themselves are measured against the roles the deal needs, taken from company context or from the user, and a departed champion is flagged. Claude receives these instructions from the account-research skill of the Common Room plugin in Anthropic's knowledge-work-plugins repository.